**Q: New to this provider. Once Terraform has fetched a Managed Agents agent, what can I actually read from it?**

The `anthropic_beta_agent` data source in the Anthropic Terraform provider exposes fourteen read-only attributes for a Claude Managed Agents agent: `archived_at`, `created_at`, `description`, `execution_identity`, `id`, `mcp_servers`, `metadata`, `model`, `multiagent`, `name`, `skills`, `system`, `tools` and `updated_at`. Three of them, `mcp_servers`, `skills` and `tools`, are attribute lists. `metadata` is a Map of String, while `execution_identity`, `model` and `multiagent` are nested attributes, and the rest are Strings. You reference these values but cannot set them in the data block.

```hcl
output "agent_name" {
  value = data.anthropic_beta_agent.example.name
}
```